Embedded resources in Model Context Protocol (MCP) prompt messages, version 2026-07-28, carry server-side content as either text or binary (blob) data. Each one MUST include three things: a valid resource URI, the appropriate MIME type, and either text content or base64-encoded blob data. In this text example, `uri`, `mimeType` and `text` meet the three requirements:

```json
{
  "type": "resource",
  "resource": {
    "uri": "resource://example",
    "mimeType": "text/plain",
    "text": "Resource content"
  }
}
```